**Asking a person when auto mode can't run its safety check**

By default, a tool call is denied if auto mode's safety check is unavailable. A TypeScript Agent SDK app on v0.3.339 or later can route such calls to its `canUseTool` permission callback instead. An approved call then executes with no check, so this suits only apps where a human responds to the callback. The routing is not total: a timed-out check is among the cases Claude Code denies on its own, and any custom auto mode block rule loaded in the session means every such call is denied. The switch is `askWhenAutoModeCannotCheck: true`.